A pull-request review bot moves long threads from one Claude model to another, and a teammate has filed a bug because reasoning disappears at those moments. Before hunting through the code, the developer should read the `reason` on each entry of `input_transformations`, the Messages API response field enabled by the beta header `thinking-binding-controls-2026-08-01`.

- `prefix_binding_mismatch` means the conversation history changed between requests. On models with preserved thinking, such as Claude Fable 5.2 or Opus 5.5+, a re-rendered system prompt, a changed tool list or a trimmed tool result causes it, and the bot's code is where to look.
- `model_binding_mismatch` means the conversation switched to a model that cannot read that `thinking` block. It is not a bug in the bot's code.

If the drops at the switch carry the second reason, the ticket describes a consequence of changing models.